**How custom icon changes are logged**

Uploading a custom icon for an organization and replacing an existing one are logged under the same activity type in the Claude Compliance API, whereas removing the icon has a type of its own. In results from `GET /v1/compliance/activities`, an upload or replacement shows as `organization_icon_updated` and a removal as `organization_icon_deleted`. This request selects the removals:

```
GET /v1/compliance/activities?activity_types[]=organization_icon_deleted
```